Claude Opus 5.5, Claude Opus 5, Claude Opus 4.8, Claude Sonnet 5.5, Claude Sonnet 5, and Claude Haiku 5.5 appear on every platform's list for async tools, the Messages API feature that leaves a slow tool call running while the conversation goes on. No other model is on all of the lists. One platform adds conditions: Amazon Bedrock (bedrock-runtime) supports these six through InvokeModel only, not Converse, and the feature isn't available there in AWS GovCloud.